Aisha limited the CRM credential to the sales channel, which is public. A week later, Claude answers an engineer in another channel with a detail about a deal that was discussed in sales. She wonders whether the credential leaked.

In Claude Tag, no request from a channel session's sandbox can carry a credential that doesn't apply to that channel. Isolating a credential, however, doesn't isolate what Claude knows. The workspace notes that Claude saves from a public channel are read by sessions in every channel of the workspace. Claude can also search public channels by keyword without being added to them, the same way any workspace member can.

Either route could explain the answer, because the sales channel is public. The public setting matters for the credential as well: access on a public channel reaches anyone who joins it.